**Troubleshooting questions after updating to Claude Code 2.1.333**

**Why does a search on my Mac miss files under `~/Library/Containers`?**
Version 2.1.333 made Claude's `find` and `grep` skip `~/Library/Containers` and `~/Library/Group Containers` when the search begins above them. Grep and Glob in the desktop app's Code tab follow the same rule.

**Why are `/stickers` and `/radio` not working?**
Both commands now need their built-in plugins running. The same requirement covers the shipped spinner tips and words, the example prompts and the tab title's mark. Check the plugins in `/plugin`.

**Why do my own spinner tips still appear when the plugins are off?**
Tips set through `spinnerTipsOverride` and words set through `spinnerVerbs` still show. The requirement applies to the tips and words that ship with Claude Code.

**Why did my mod stop seeing the output of `/compact`?**
A mod is an extension that hooks Claude Code's events, and output reaches `session.append` by a named door. In 2.1.333, what `/compact` prints moved to door `compaction`. This breaks mods that match that output on door `command`.

**Why is my `prompt.attachment` hook not asked again when a session resumes?**
The resume now reuses whatever rewrite or leave-out the hook made earlier. That reuse has two exceptions: a new mod hooks it, or this call is made:

```js
$.ui.invalidate('prompt.attachment')
```